**Q: In the Wordpress MCP plugin for Claude, drafting blog posts goes through wp-admin, same as logging into the WordPress dashboard, correct?**

No, drafting posts belongs to a different component. The Wordpress MCP plugin in the Claude marketplace assigns that work to `wp-content`, which manages WordPress content through the WordPress MCP Adapter. Its listing says to use `wp-content` when the user asks to "create a post", "edit a page", "publish content", "update my WordPress site", "draft a blog post" or "manage media". The plugin's `wp-admin` component is described as covering site administration instead, with requests such as managing users, updating settings and checking plugins. Writing, editing, publishing and media handling are all listed under `wp-content`.